Elena maintains an open-source library on GitHub. New issues pile up unsorted, pull requests wait days for a first look, and routine upkeep happens only when she remembers. She has been running Claude Code by hand on her laptop each evening to catch up.

The Claude Code GitHub Actions integration moves that work into her CI pipeline, the automated jobs attached to her repository. With Claude running there, she can use it for automated PR reviews, issue triage, and scheduled maintenance, which are the three chores on her list.

At her day job the repositories are on GitLab. The counterpart there is the Claude Code GitLab CI/CD integration, which does for GitLab what the GitHub Actions integration does for GitHub and serves CI-driven automation on that platform. The choice between them follows where the repository is hosted.